**Is the problem in the request or in the setup?**

Sometimes a request is well within the limits and still gets a `400` from the Usage and Cost Analytics API's beta reporting by project tag. Two things about the organization are worth checking. Has it created the tag key that the request groups by? The claude.ai tags page, https://claude.ai/admin-settings/tags, shows the tag's name for comparison. Does it have access to project tags at all? That answer is in the support article titled "Track spend by cost code with project tags".